**Reading `=XX` sequences and hashes in AWS session names**

An AWS session created by the Claude apps gateway may not match a developer's email or user ID exactly. A sequence such as `=XX` is hex for one UTF-8 byte of a character outside the set of ASCII letters, digits and `_+,.@-`, so a multi-byte character yields several such groups. A prefix followed by a hash means the name exceeded 64 characters. Both rules apply to the per-developer sessions that `session_name` (`email` or `sub`) enables in an upstream's `assume_role` block.